**Error code `sandbox_egress_restricted`**

`sandbox_egress_restricted` is an error code that the Set Plugin Installation Setting endpoint can return with HTTP status 403. It appears in the response body as the value of `error.details.error_code`. The endpoint, `POST /v1/organizations/plugins/{plugin_id}/installation_settings/{target}`, can also return the general HTTP errors that any method can return. It belongs to the Plugins API, which is available to Claude Enterprise organizations only.